**Windows user here. Can a Claude Code hook run PowerShell, and do I need PowerShell 7 for it?**

Yes to the first, no to the second. On Windows, add `"shell": "powershell"` to a command hook and that individual hook runs in PowerShell:

```json
{
  "hooks": {
    "PostToolUse": [
      {
        "matcher": "Write",
        "hooks": [
          {
            "type": "command",
            "shell": "powershell",
            "command": "Write-Host 'File written'"
          }
        ]
      }
    ]
  }
}
```

Claude Code picks the executable itself. It looks for `pwsh.exe`, which is PowerShell 7 and later, and otherwise falls back to `powershell.exe`, the executable for Windows PowerShell 5.1. The setting is per hook, so add it to each command hook you want PowerShell to run.